A wholesale florist keeps products and growers in one table keyed by ID. Its developer wants the smallest request that lets the model look up either kind of row and consider what came back before continuing.

Interleaved thinking, which is thinking between tool calls, comes with adaptive thinking on the Messages API. One tool covers both lookups. In this Python SDK call, `get_record` takes an object with one required string, `id`, and `display` set to `"summarized"` makes the thinking of Claude Opus 5.6 readable. `messages` holds the conversation so far, with earlier responses sent back whole.

```python
client = anthropic.Anthropic()

response = client.messages.create(
    model="claude-opus-5-6",
    max_tokens=16000,
    thinking={"type": "adaptive", "display": "summarized"},
    tools=[{
        "name": "get_record",
        "description": "Get a product or supplier record by ID.",
        "input_schema": {
            "type": "object",
            "properties": {"id": {"type": "string"}},
            "required": ["id"],
        },
    }],
    messages=messages,
)
```